An office manager at a veterinary group, Dana, was told to get Claude into the company Slack. She opens the admin page that a colleague sent her and finds two buttons, **View setup guide** and **Go to chat**, with nothing that begins the process.

The page is the right one. Setup for Claude Tag, which is Claude working in a team's Slack channels, begins at `claude.ai/admin-settings/claude-tag`. An account that can run setup sees **Start setup** there, or **Resume setup** if setup was started earlier.

The two buttons in front of Dana mean that the account she is signed in with can't run setup. Running it requires the Owner role in a Claude organization on a Team or Enterprise plan. If Dana isn't an Owner, she can ask one to run setup or to promote her at `claude.ai/admin-settings/members`.